**Q: Weird one: my health check says the Zoom credentials are set, yet every Scribe API call fails. How can both be true?**

A health check that only tests whether a value exists can pass on placeholder text. The Zoom plugin's Scribe troubleshooting guide in anthropics/knowledge-work-plugins says the likely cause is an environment file that contains literal placeholders such as `${ZOOM_API_KEY}` or `${ZOOM_API_SECRET}` rather than actual credentials.

Its guardrail has two parts. Treat credentials as present only if they are real values, not unresolved shell placeholders. Then fail fast with a clear credential error before attempting any Zoom calls, so the problem surfaces as a configuration error instead of a failed API request.